New slides should look like they belong in the deck, with the same fonts, colors and layouts as the rest. Claude works toward that by reading the presentation's color scheme, fonts, layouts and slide master and applying them consistently. If the template is complex or heavily customized, the result always needs a check against the organization's brand guidelines. This template-aware behavior belongs to the Claude for PowerPoint add-in.